A ski resort runs two Python features on Claude. The trail-conditions chat shows text as Claude writes it and afterward needs the whole reply, while a background process only logs each piece of the response as it passes and discards it. The developer wonders whether both should be written the same way.

The Anthropic Python SDK has two streaming styles, and each feature suits a different one. The chat fits `client.messages.stream(...)`, a context-manager helper that adds accumulation and SDK-specific events and exposes both the text and the final message. The logger fits the lower-level `client.messages.create(..., stream=True)`, which hands back nothing but an iterable of events. That form consumes less memory, since it never builds up a final message object.

```python
from anthropic import Anthropic

client = Anthropic()

stream = client.messages.create(
    max_tokens=1024,
    messages=[{"role": "user", "content": "Describe spring skiing."}],
    model="claude-opus-5-6",
    stream=True,
)
for event in stream:
    print(event.type)
```